**Claude Code quits immediately when I use `--mcp-config` on my work laptop. Why?**

Your organization has most likely deployed a `managed-mcp.json` on that machine. Administrators use this file to take exclusive control of which MCP servers Claude Code loads. On a workstation where that file is present and Claude Code can read and parse it, supplying servers through the `--mcp-config` flag makes the program exit during startup with this message:

```text
You cannot dynamically configure MCP servers when an enterprise MCP config is present
```

The exit is policy enforcement: under the managed file, users can't add servers with that flag. Cloud sessions react differently. They skip servers that the host delivers through `--mcp-config`, apart from a few exceptions.